When every cell in an unannotated query dataset comes out of scANVI label transfer with one and the same predicted cell type, the stated explanation is that the query is too different. Two steps are recommended in response: checking the quality of the data and trying another annotated reference. The scvi-tools skill of Anthropic's bio-research plugin gives this guidance in its label transfer reference, under the issue named "All same prediction".